**Finishing a file-based Idira SWA connection to the Claude API (Python)**

Secure Workload Access (SWA), the SPIFFE implementation in Idira Secrets Manager, issues your workload a JWT-SVID, a short-lived JWT that carries its SPIFFE ID. Workload Identity Federation (WIF) exchanges that JWT-SVID for an Anthropic access token. This how-to assumes that your federation issuer, rule and service account exist and that spiffe-helper is writing the JWT-SVID to a file.

1. Set five environment variables on the workload:

| Variable | Value |
| --- | --- |
| `ANTHROPIC_FEDERATION_RULE_ID` | The federation rule's ID |
| `ANTHROPIC_ORGANIZATION_ID` | The organization's ID |
| `ANTHROPIC_SERVICE_ACCOUNT_ID` | The Anthropic service account's ID |
| `ANTHROPIC_WORKSPACE_ID` | The workspace's ID |
| `ANTHROPIC_IDENTITY_TOKEN_FILE` | `/run/swa-agent/anthropic/token` |

2. Run a test call from the place where the workload runs. The Python client takes no credential arguments, because it finds the IDs and the token path in the environment:

```python
import anthropic

client = anthropic.Anthropic()

message = client.messages.create(
    model="claude-opus-5-6",
    max_tokens=1024,
    messages=[{"role": "user", "content": "Hello, Claude"}],
)
print(next(block.text for block in message.content if block.type == "text"))
```

3. Confirm two results. Claude must reply, and the **Authentication events** tab of the Workload identity page in the Claude Console must list a successful exchange.

You don't need code to reload the JWT-SVID. spiffe-helper replaces the file before the token expires, and the SDK reads the file again whenever it needs a new access token.